Ingrid's company signs its internal MCP servers with a private certificate authority, and the MCP Inspector can't connect to them. A colleague suggests switching off certificate checks altogether.

Two Node.js variables address this, and they differ greatly in reach. `NODE_EXTRA_CA_CERTS` is the preferred one. It names a PEM file of extra CA certificates, or the self-signed certificate itself, that Node trusts in addition to its bundled ones. The file is read once at startup.

```bash
NODE_EXTRA_CA_CERTS=./company-ca.pem mcp-inspector --tui
```

The colleague's suggestion is `NODE_TLS_REJECT_UNAUTHORIZED=0`. It disables certificate verification for every TLS connection the process makes, OAuth servers included, so it is for local development only. Both variables belong to Node rather than to the Inspector, and they work because every Inspector client connects from Node.